**Admin means I can manage every agent and vault in the Claude Console, right? This is Claude Platform on AWS.**

Not automatically. The **Admin** role does open all the Claude Console pages and settings that Claude Platform on AWS makes available, while the **Developer** role provides read access to usage, cost, and rate limit information. The Console role is only one layer, though.

On pages such as **Workspaces**, **Agents**, and **Credential vaults**, the IAM policies of the principal you signed in with determine what you can see and change, and that applies to Admin and Developer alike. If an Admin can't manage something on one of those pages, look at that principal's IAM policies.